# Questions and Answers: Unwanted Signal After Single-Cell QC

The answers here follow the scverse QC guidelines in the single-cell-rna-qc skill of Anthropic's bio-research plugin, which address quality control (QC) of single-cell RNA-seq data.

**My clusters seem to separate by quality. What do the guidelines suggest?**
Quality-driven clustering in downstream analysis is one of three reasons they give for considering more stringent filtering. Stringent means a lower MAD threshold. MAD stands for median absolute deviation, and outlier bounds sit a chosen number of MADs on either side of the median, so a lower number narrows the bounds.

**What are the other two reasons for lowering the MAD threshold?**
One is a suspicion of high ambient RNA contamination. The other is seeing many low-quality cells in the QC visualizations.

**The cell cycle appears to confound my biological signal. Which step addresses that?**
The guidelines recommend cell cycle scoring for this situation and name scanpy's `score_genes_cell_cycle` as the tool. Scoring allows an analysis to regress out cell cycle phase or to account for it in another way.

**Does the skill's workflow perform cell cycle scoring itself?**
It does not. Cell cycle scoring appears among the advanced QC considerations, under the heading "Not Included in This Workflow".

**What else falls under that heading?**
Three more steps are listed there: ambient RNA correction, doublet detection and batch correction. The guidelines name other tools for each of them, so a project that needs any of the four steps has to run it apart from the single-cell-rna-qc workflow.